Two colleagues at an art college want to teach students how to collaborate with AI. Wen has a full semester with beginners, while Dario has a single workshop with final-year students. They tried sharing one slide deck, and it suited neither group.

Teaching AI Fluency, a Claude Academy course for faculty and instructional designers, addresses this mismatch. It covers four approaches to teaching the AI Fluency Framework: linear, non-linear, focused, and loop-based. By the end of the course, educators are able to select one of these approaches and adapt it for their own students and context. Wen and Dario can each take the course, compare the four options, and choose separately. They do not have to land on the same approach, because the choice depends on who their students are and the setting in which they teach.